A before/after transcript pair shows one prompt twice: the output of the Claude-powered app at baseline next to its output under the winning version. The final report of `/claude-api hillclimb`, the workflow that improves an app in rounds against a fixed eval, includes two or three such pairs. The cases are picked to illustrate the behavior that the changes were targeting. Their job is to let the reader see the quality change directly instead of accepting the score on faith.